A website owner may want to block their site from Claude web search with a bot-level control that isn't limited to media files. Shutting out the crawlers of Anthropic's search partners through robots.txt is specified for images and video, so it has a narrower scope. The option that covers every content type is to disallow Anthropic's own bots, following the instructions Anthropic provides for that purpose.